An IT manager at a publishing house left provider-side review of risky actions disabled during a gateway rollout. He assumes that nothing is reviewed now and that nothing will change later. Both assumptions are wrong.

The key involved is `inferenceGatewayAutoModeServerChecks` (**Server-side Auto mode checks**, boolean, since version 4.16336.0) in Claude Desktop on 3P. While it is off, Manual shell commands in the Claude tab get no check. Other risky actions are still reviewed, by a built-in check, until Anthropic ends that check.

After the built-in check ends, the apps ignore the off value for those other actions. Off will then cover only shell commands outside Auto mode. The key is deprecated for Auto mode in favor of **Allow Auto mode**, and turning that setting off is how the manager keeps session details from the provider in Code.